`dcf_sensitivity` is the NumPy array that holds discounted cash flow (DCF) sensitivity data in Task 4 (Chart Generation) of the initiating-coverage skill, in `anthropics/financial-services`. Each entry is a price per share. Rows correspond to WACC (weighted average cost of capital) values, and columns correspond to terminal growth rates. The skill illustrates the layout with sample numbers:

```python
import numpy as np

wacc_values = [7.0, 8.0, 9.0, 10.0, 11.0, 12.0]
terminal_growth = [1.5, 2.0, 2.5, 3.0, 3.5]

dcf_sensitivity = np.array([
    [66, 71, 76, 82, 89],
    [58, 62, 67, 72, 78],
    [52, 55, 59, 63, 68],
    [47, 50, 53, 56, 60],
    [42, 45, 48, 51, 54],
    [39, 41, 44, 46, 49]
])
```